**Raising the iteration count on an outcome, and reading the echo**

Twenty is as high as the iteration count can go when a goal is defined in Claude Managed Agents (beta), and three is what applies if no count is given. A developer who wants ten rounds on a long report writes `"max_iterations": 10` in the `user.define_outcome` event. The copy of that event that comes back holds more than what was sent: it carries an identifier for the outcome in `outcome_id`, together with a field named `processed_at`.